# How to delete a classic project that still has chats (Compliance API)

A classic project is one whose `is_coordinated` field is `false`. The Compliance API refuses to delete such a project while chats remain attached to it, so the chats have to be cleared first.

**1. Recognize the refusal.** `DELETE /v1/compliance/apps/projects/{project_id}` returns HTTP 409 with a message like this one:

```text
The "claude_proj_01KGp4eZNug9ri4kE35RSppq" project cannot be deleted as it has chats attached to it. Delete or detach all chats, and try deleting the project again.
```

A 409 tells you that the request was well-formed and authorized, and that the resource's current state is the obstacle. Test for the status code. The body's `error.type` is `invalid_request_error`, the same value a 400 carries, so the type cannot identify a conflict.

**2. Collect user IDs.** The chat list accepts the `project_ids[]` filter only together with at least one `user_ids[]` value. Get those IDs from List organization users.

**3. List the project's chats.**

```http
GET /v1/compliance/apps/chats?user_ids[]={user_id}&project_ids[]={project_id}
```

**4. Delete each chat.**

```http
DELETE /v1/compliance/apps/chats/{claude_chat_id}
```

**5. Send the project delete again.**

```http
DELETE /v1/compliance/apps/projects/{project_id}
```

If a page of the chat list comes back as HTTP 429 along the way, wait the number of seconds given in the `retry-after` header and repeat the call. Leave the pagination cursor, the marker of your position in the list, where it was. The refused request delivered no data, so the cursor from the last page that succeeded still points to the right place.